To look at what a household holds, what its market value is, how its assets are allocated and how it has performed, an investment professional can work in Claude with their firm's Addepar data. These four kinds of household analysis are listed uses of Addepar MCP, the connector from Addepar on the Claude marketplace.